Every wedding and gala at a large catering company gets a job number in the booking system and its own claude.ai project in Claude Enterprise. With hundreds of events a year, no coordinator can click through claude.ai labeling them all, and hand-typed numbers drift from the booking system.

Setting project tags through the Admin API suits both problems. A project tag, in beta for Claude Enterprise, is a label on a claude.ai project, made of a tag key such as `cost_code` and a value such as `CC-4410`. The Admin API route fits when there are too many projects to tag by hand, or when the codes live in another system that claude.ai should match. The tags let the company charge Claude spend back to a cost center, a client-matter number or another code, and get one total for a group of projects. Requests send the `ce-project-tags-2026-10-09` beta header.